The Messages API gives two ways to apply Claude Platform data residency to inference. One is per request: the `inference_geo` parameter goes into a `POST /v1/messages` call, with `"us"` for US-based infrastructure only or `"global"` for any available geography.

```json
"inference_geo": "us"
```

The other is per workspace: a default inference geo, the `default_inference_geo` setting in the Claude Console. The parameter works on supported models only, and the workspace's inference geo settings are not configurable on Claude Models on Google Cloud (Anthropic managed).